A learning and development specialist at a hotel group has drafted an hour-long slide lecture to teach staff Claude. Claude Academy's rollout playbook points her elsewhere: training should be hands-on-keyboard when possible, since the value appears in doing and not in watching. When designing it, she should reference Anthropic's research-backed AI Fluency principles.

Training is really three jobs, depending on where a user stands. The first, Activation, takes every user from zero to a first successful task with a connector, which gives Claude access to a tool such as Google Drive. Next, users build competence with skills (instructions for a specific task) and plugins (packages of skills and connectors). Finally they reach the point where Claude runs workflows for them automatically. She rebuilds her opening session so each attendee completes one real task with a connector.